**Small changes in a big, fragile codebase**

Fatima works on a billing system that has grown for a decade. A change to one function often ripples into places nobody expected. She wants AI help with edits, but she worries about an assistant that rewrites more than she asked for and breaks something that worked. She also doesn't want to sit waiting for the code to appear.

Claude Sonnet suits this work. It combines strong coding ability with fast text generation, and many developers value its ability to make precise edits to complex codebases without breaking existing functionality. Both of Fatima's concerns, careful changes and quick output, match those strengths.

Sonnet is the balanced option among Claude's three model families, sitting between Opus and Haiku on intelligence, speed and cost. Fatima can select it for her everyday editing of the billing code.